**Q: Our HTTP client retries every 503 with backoff. That's fine for all the Linked billing user profile calls, right?**

It's fine for the status check only. In Claude Platform OAuth Linked billing (beta), retry `GET /v1/user_profiles/{id}` with backoff after a `503`.

A `503` from `POST /v1/user_profiles/{id}/unlink` can mean that only some connections, the records tying a customer's organization to the profile, were ended. Send a revocation request to `auth.claude.com` for every `connection_id` you had stored before the failed call. That works at any time and spares any connection the customer created afterward.

Repeating the unlink works within a day of the first attempt, but it also ends newer connections. Past a day, it can return `200` with an empty list while the remains of those partly ended connections keep OAuth tokens or billing access.